Subtitle editors want to see a list of proposed timing fixes before an agent touches a film's caption files. The developer offered this through plan mode in the Claude Agent SDK and is now porting the tool to Claude Managed Agents (beta), where Anthropic runs the agent loop and plan mode becomes the client's job.

The replacement is two sessions. A session is one run of the agent, with its history stored server-side. The first session does only the planning: send a `user.message` that asks for a plan and no edits, and collect the text from the `agent.message` events. After the editor approves, a second session runs the plan. In Python, with an existing `agent` and `environment`, each of the two sessions starts the same way:

```python
session = client.beta.sessions.create(
    agent={"type": "agent", "id": agent.id, "version": agent.version},
    environment_id=environment.id,
)
```

Send the approved plan as the second session's `user.message`.